For a weekly review, Omar wants to count how often his research agent replied and which kinds of tools it reached for. His script lumps all tool activity into one number.

The beta List Events endpoint for Managed Agents on Amazon Bedrock, `GET /anthropic/v1/sessions/{session_id}/events`, already separates these by `type`:

- `agent.message` is the agent's response in the conversation.
- `agent.tool_use` is emitted when the agent invokes a built-in agent tool.
- `agent.mcp_tool_use` is emitted when it invokes a tool provided by an MCP (Model Context Protocol) server.
- `agent.custom_tool_use` is emitted when it calls a custom tool.

With the JSON response parsed into `response`, this Python tallies one page of events:

```python
from collections import Counter

counts = Counter(event["type"] for event in response["data"])
print(counts["agent.tool_use"], counts["agent.mcp_tool_use"], counts["agent.custom_tool_use"])
```